Elena has submitted a proposal to the Model Context Protocol (MCP) project and is checking for news several times a day. She would like to know the rhythm on which proposals are discussed and voted on.

The Core Maintainer group, which steers the MCP specification and overall direction, meets every two weeks. Those meetings cover discussing and voting on proposals, along with any other topics that need attention. Smaller proposals have a second path: if needed, they can be discussed and voted on in the shared Discord server used by MCP maintainers.

A friend told Elena that the maintainers also gather face to face. The Lead Maintainer, Core Maintainer and Maintainer group should attempt to meet in person every three to six months, which is a separate and much slower cadence than the two-week meetings.